Users can add their own MCP servers to the Claude Desktop app, and an administrator may need to decide where the organization's managed `allowedMcpServers` and `deniedMcpServers` lists apply to those additions. Starting with Claude Desktop v6.28899.2, that choice is made with a key in managed settings called `desktopMcpServersListScope`.